# Preflight checklist before editing a Bundle

Several `400` responses from the Claude Tag API can be avoided by inspecting a request before it leaves. The API is a beta limited to Claude Enterprise organizations, and every request needs this header:

```text
anthropic-beta: experimental-claude-tag-2026-10-21
```

A Bundle is the resource that holds instructions, repositories, plugins, credentials and domain entries. Run through these questions for each change to one.

1. **Does the request add a plugin?** Count the distinct values in `plugin_ids`. More than 200 yields `plugin_limit_exceeded`, so trim to 200 or fewer.
2. **Does it add an entry to a repository list?** That list may hold 1000 entries at most, or the API answers `repository_limit_exceeded`. When write access to a whole GitHub organization is what you intend, one `owner/*` entry in `repositories` grants it. The same code appears when the Bundle would span too many GitHub accounts, or too many repositories in a single account.
3. **Does any repository move between access levels?** Include `repositories` and `read_only_repositories` together. With the write list alone, an added entry that covers a read-only repository returns `repository_read_only`. With the read-only list alone, an added entry naming a writable repository returns `repository_writable`. In C# and Go the fields are `Repositories` and `ReadOnlyRepositories`, while Java and PHP call the second one `readOnlyRepositories`.
4. **Does a credential point at an Anthropic host?** Check both `allowed_hosts` and `auth.token_endpoint`. Certain hosts, Anthropic's own among them, are out of reach for every credential and return `credential_host_not_allowed`. Take the host out.